One developer who opens Claude Code many times adds many sessions but remains a single active user, and a session in which nobody submits a prompt adds no active user at all. Both cases still push up the session total in Claude Code's OpenTelemetry export. For that reason, the metric `claude_code.session.count` measures sessions started and is not a measure of how many people actively use Claude Code.